**Q: The AI Fluency framework has both "Delegation" and "Task Delegation." Aren't those the same thing?**

They are related, but one contains the other. In Claude Academy's AI Fluency Framework Foundations course, Delegation is the whole competency, and Task Delegation is one of its three components. Task Delegation is the process of strategically distributing work between humans and AI so that each side's strengths get used. The other two components deal with understanding: Problem Awareness covers your goals and the work involved, and Platform Awareness covers what different AI systems can and cannot do. Task Delegation is the part where the work itself gets divided up.